**Review comments on a deployment plan for an MCP tunnel in Claude Enterprise**

The plan covers an MCP tunnel, which lets Claude call MCP servers through a tunnel stack deployed by the team. Five statements need changes.

> "Run four replicas for availability."

Reduce this to three. Every pod or host running the stack is a tunnel client, and the tunnel permits 4 at once. A change can add one, so 3 is the most to run across all clusters and hosts. Past 4, a client may connect successfully and then be refused on a later reconnection.

> "The export tool takes about five minutes."

That is 300 seconds, and a tool call can run for at most 240 under the size and timeout limits for connectors. The export has to be shortened or divided.

> "Exports append rows. Calls won't drop outside maintenance windows."

They can. The tunnel client's connections close as a matter of routine at any time of day, and in-progress calls can fail then. The member or Claude must resend the call, which could append rows twice. Longer calls are more exposed, so make this tool safe to repeat.

> "The MCP server is IPv6 only."

The proxy can't reach it, since it uses IPv4 only. The IPv4 address also has to be in an allowed range: RFC 1918 private ranges by default, or another range you allow. Otherwise expect `IP validation failed` in the proxy log.

> "Members auto-connect through Enterprise Managed Auth."

That feature doesn't work through a tunnel. Plan for each member to sign in to the MCP server with OAuth.